Where should a Claude agent on a long task write each thing it needs to remember? A test result or a task's status has a defined shape, so it belongs in a structured format such as JSON, where the schema requirements are explicit to Claude. A remark about general progress or context has no fixed shape and works well as freeform text. A history of finished work with points to restore is what git supplies. Together these make up the state management practices recommended for long-horizon Claude agents.